When a senior engineer leaves a board-game marketplace, the team discovers that the script gathering Claude usage numbers has been borrowing the admin secret she used for everything else. It sits in a shared notes file, and a calendar reminder to replace it was snoozed months ago.

For calls to the Usage and Cost Analytics API (in beta) with an Admin API key, three practices apply. The service that collects the data gets a key of its own. That key lives in a secrets manager. It is rotated regularly.

The calendar reminder can go too. For a Console Admin API key, setting a key expiration at the time the key is created enforces the rotation. The team therefore creates a new key dedicated to the collector, sets its expiration during creation, and puts it in the secrets manager.